**Q: We're building a web app that other companies' Zoom users will sign in to through their browsers. That's the three-legged authorization code setup, isn't it?**

Yes. The `zoom-oauth` skill in the Zoom plugin for Claude (anthropics/knowledge-work-plugins) calls it User Authorization and recommends it for apps built for other users or accounts when the device has a browser. It uses a General app and the grant type `authorization_code`. Its industry names are Authorization Code Grant and three-legged OAuth, where a user takes part alongside the client and the server. One condition applies: if your app is a public client, meaning one that can't keep secrets such as a mobile app or SPA, add PKCE (Proof Key for Code Exchange).